Repeating a model in a chain of fallback models isn't allowed on the Claude API. When two entries resolve to one model, the server-side fallback beta, which retries refusals on other models, answers with a 400 error, and removing either entry fixes it:

```text
`fallbacks[{index}].model` '{entry}' duplicates an earlier entry in the fallback chain.
```

Length is capped too. More than three entries yields the 400 error `fallbacks: List should have at most 3 items after validation, not {count}`, so trim the list to three or fewer.